**What is the Zoom Video SDK UI Toolkit, and why does it come up in Claude's Zoom plugin?**

The Zoom Video SDK UI Toolkit is a pre-built, low-code video chat interface powered by Zoom Video SDK. It gives you ready-to-use video components, so you don't have to build the user interface from scratch. The partner-built Zoom plugin in Anthropic's knowledge-work-plugins repository on GitHub includes a reference on the toolkit inside its video-sdk skill. That plugin is a Claude plugin for planning, building, and debugging Zoom integrations, and one of its jobs is to route the user into the right Zoom references. The UI Toolkit reference is one of them.